**I'm new to Claude Code skills and can't think of anything to build. What do people actually make?**

A skill is a repeated workflow saved as `.claude/skills/<name>/SKILL.md`. The Claude Code team at Anthropic offers three ideas:

- **A `/techdebt` command.** It runs at the end of every session and looks for duplicated code.
- **A context sync command.** It pulls 7 days of Slack, GDrive, Asana and GitHub into one context dump.
- **Analytics-engineer agents.** They write dbt models, review code and test in dev.

These are ideas for you to build. To find your own candidates, list the tasks you repeat more than once a day.